**Marking outcomes in a note-filing agent**

Zanele's study-notes agent uses the text editor tool and one quick custom lookup, and her application runs both. Nothing is slow. She wants every result to state plainly whether it succeeded, and she wonders whether that commits her to the setup for background work.

It doesn't. The `status` field of a Claude API `tool_result` has the value `running` for async calls, which are custom-tool calls whose outcome arrives later. Its other two values, `completed` and `failed`, have wider reach: the first result of any tool that the application runs can carry either one, and such a call doesn't need the wait tool.

```json
{
  "type": "tool_result",
  "tool_use_id": "toolu_03",
  "content": "The file notes/biology.md doesn't exist.",
  "status": "failed"
}
```

A block with `status` can't also have `is_error`, and `failed` content must be non-empty text.